**IG vs. WG in MCP**

*What's the difference?*

Problems versus solutions. SEP-1302, a Model Context Protocol governance proposal created on 2025-08-05 and now kept as a Final historical record, drew the line this way. An Interest Group (IG) facilitates discussions in order to define the problems that MCP should solve. A Working Group (WG) pushes specific solutions forward, with members collaborating to produce deliverables. Those deliverables take the form of SEPs (MCP proposals) or community-owned implementations of the specification. If you want to talk through what is going wrong in some area, that is IG territory. If you want to help write a proposal or build an implementation, that is what a WG does.